**Q: First week using the Compliance API here. Someone made a copy of my Claude artifact. What does that look like in the activity feed, and did it change my original?**

Your original is untouched. `GET /v1/compliance/activities` records the copy as `claude_artifact_duplicated`, which means a user duplicated an artifact they could view into a new artifact that they own. The actor on the event is the user who created the copy, and the artifact that was copied is not modified.

Two neighboring types are useful while you learn the feed. `claude_artifact_created` records that an artifact was created, and `claude_artifact_access_failed` records that an attempt to access an artifact failed.